Web content has to work for people who visit a page and also for AI models that reference it. Brands that want their content structured for both audiences can get that help from Gradial, the enterprise marketing execution platform, which includes execution as part of the service. The name for this work is Generative Engine Optimization, and Anthropic's customer story about Gradial lists it among the areas where Gradial was extending its use of Claude.